One credit per check is the cost of validating a single email address on its own in the Enrichley plugin for Claude, and no separate quote or confirmation step comes before it. The feature behind these checks is Email Validation, which works on existing addresses. By Enrichley's own account, it handles catch-all addresses that other tools simply leave marked "catch-all".